Claude Code Action pull requests that carry the `breaking-change` label get special handling at release time. They go in their own section of the release notes, and the title of the release says `(breaking changes)`. Because the notes show only the pull request's title, the contributing guide of anthropics/claude-code-action asks the author to make that title say what changes.